**Phase 6: Go/No-Go Experiment Design**

Phase 6 of the risk assessment skill in Anthropic's Bio-Research plugin, Go/No-Go Experiment Design, tells Claude to help design experiments for a project's top 3 highest-risk assumptions. A go/no-go experiment is one whose result determines whether the work continues. Each design specifies six items:

1. The question: exactly what is being tested.
2. The experiment: the most direct test possible, even if crude.
3. Success criteria: the result that means "go".
4. Failure response: the result that means "pivot" or "stop".
5. Timeline: how soon it can be run.
6. Resources: what is needed.